**Can a silent agent be asked to report partway through a job?**

Yes. Take a Claude Sonnet 5.5 agent on the Claude API that is fixing failing tests and has run tool after tool without a word for the user. The application can step in during the run and ask for a progress update, the short note that Claude writes between tool calls (a beta feature). The vehicle for that request is a turn-scoped system message, and the example that walks through it is called "Reminding a quiet agent to send progress updates".